**Q: While Claude is busy in Claude Code I often think of a follow-up. How can I send it so that it definitely waits and doesn't cut into the current turn?**

Press Ctrl+X Enter, the default binding for `chat:queueSubmit` in the `Chat` context (the main chat input area). The action submits your message marked to wait its turn. While Claude is working, Claude Code queues the message and never interrupts the turn.

It differs from `chat:submit` (Enter) in one more way: `chat:queueSubmit` submits the draft even while an autocomplete suggestion is highlighted.

The action requires Claude Code v2.1.247 or later, so check your version if the shortcut isn't available.